# Diagnosing a failed browser sign-in on the Claude apps gateway

A first sign-in to the Claude apps gateway can break at several points between the gateway's `/device` page and validation of the id_token that the identity provider (IdP) returns. Each case below has a fix in the `oidc` block of `gateway.yaml`.

*Chrome blocks the redirect away from `/device`.* That page sends a `Content-Security-Policy: form-action` directive that permits `'self'` and the origin of the discovered `authorization_endpoint`. Chrome applies the directive to every hop of the redirect chain, so a second host needs to be allowed too. Typical setups are Azure AD federated to ADFS, hub-spoke Okta, and a corporate SSO interceptor. Put each origin that the authorization request may redirect through in `form_action_origins`.

```yaml
oidc:
  form_action_origins:
    - https://hub.example.com
    - https://sso.example.com
```

*The IdP rejects a scope it doesn't recognize.* The gateway asks for `[openid, profile, email, offline_access]` unless `scopes` overrides the list in full. Keep `openid`, which is mandatory. If you drop `offline_access`, refresh tokens are disabled and developers log in through the browser again every `session.ttl_hours`.

*The IdP rejects PKCE.* An S256 PKCE challenge goes out on the authorization request by default. An IdP that refuses PKCE for this confidential client is the only case for `use_pkce: false`.

*Login completes, then "token expired / not yet valid" appears.* The gateway host and the IdP may disagree about the time. `clock_skew_seconds` starts at a strict `0`, and a higher value tolerates drift when the gateway validates the id_token's time claims.